# Code review: three comments on a Claude Code plugin change

A teammate opened a pull request for a Claude Code plugin. The reviewer tried it in Claude Code and left three comments, each tied to a message that Claude Code displayed.

**Comment 1, on the `${user_config.*}` references.** "The change uses `${user_config.*}` in three places, and Claude Code raises a plugin error for each one. Here are the message forms:"

```text
references ${user_config.*} in a shell-form command
Monitor "<name>" from plugin <plugin> references ${user_config.*} in its command
headersHelper for MCP server '<name>' references ${user_config.*}
```

"So the reference is a problem in a shell-form command, in the command of a plugin monitor, and in the `headersHelper` of an MCP server. Each place has its own message, so please go through all three before you ask for another review."

**Comment 2, on the `agent` setting.** "The plugin sets `agent`. That plugin setting is deprecated, and Claude Code says so with ``A plugin's `agent` setting is deprecated``. I wouldn't add new code that depends on a deprecated setting."

**Comment 3, on the npm source.** "Claude Code reported `An npm plugin source must name a registry package`. When a plugin's source is npm, Claude Code needs the source to name a registry package, and this one names something else. Please correct the source."

The reviewer added that the CLI, the Desktop app and cloud sessions all wrap the same Claude Code CLI, so these messages apply on each of them.